**Why are the data-gathering subagents in the estate-and-tax-brief skill told not to flag anything? Wouldn't it be faster if they spotted mismatches while they were reading?**

The estate-and-tax-brief skill, part of Anthropic's Claude for Financial Advisors plugin, keeps reading and judging separate on purpose. Each `claude-for-financial-advisors:source-extract` subagent queries one system and returns a filled schema block, a set of fields exactly as that system returned them. The subagents are instructed not to interpret, match or flag anything. The skill's Step 5 comparison needs both sides delivered as raw normalized lists. If a subagent had already decided what matched or what looked wrong, it would pre-empt that comparison with a read that Claude can't audit.